Video dimensions in an embedded Zoom meeting are set under `video.viewSizes`, where `default` and `ribbon` each take a width and height; `video` also holds `isResizable` and `popper.disableDraggable`. For what the Zoom plugin's Embed Meetings guide calls active speaker view, it sets `activeStateEnabledMode` to `{ enabled: true }`. These options all live in the `customize` object that Component View of the Zoom Meeting SDK reads from `client.init()`.

```javascript
await client.init({
  zoomAppRoot: document.getElementById('meetingSDKElement'),
  customize: {
    video: {
      viewSizes: {
        default: { width: 1280, height: 720 }
      },
      popper: {
        disableDraggable: false
      }
    },
    activeStateEnabledMode: {
      enabled: true
    }
  }
});
```